**A tutorial left me thinking that skills reach a Claude Managed Agents agent only by upload. Is that the whole story?**

It's one route of two. Besides uploading, Claude Managed Agents can load skills from the codebase in a GitHub repository. Teams that keep skills next to their code can have them picked up from there instead of uploading them.

For this route, the skills belong in the `.claude/skills` directory at the root of the repository, and they are discovered at session start. A session is the per-run object that references your persisted agent config and gets its own container as a workspace. The agent config also has its own `skills` field, which is a top-level field on `POST /v1/agents`.